After downloading a batch of files that Claude generated, a backup technician wants proof that each copy arrived intact. He finds two checksums for one file, and they look nothing alike.

The Claude Compliance API offers an MD5 hash in two places, with different encodings. The metadata object, `GeneratedFileRetrieveResponse`, has an `md5` field holding the lowercase hex MD5 of the stored file. It is null when no stored hash is available. The sibling download endpoint also sets a `Content-MD5` header:

```
GET /v1/compliance/apps/chats/generated-files/{claude_gen_file_id}/content
```

That header is base64-encoded per RFC 1864 and computed over the exact served bytes. To check a download, he hashes the bytes he received, encodes the digest as base64 and compares it with `Content-MD5`. A comparison with `md5` needs the lowercase hex form, and it is possible only when the field is not null.